**Which environment variable makes several Claude requests show up as one conversation in my traces?**

None is listed for that, so set it in code. The Anthropic SDK's OpenTelemetry option is `conversation_id`, spelled `conversationId` in TypeScript, Java and PHP, `ConversationId` in C#, `option.WithOpenTelemetryConversationID()` in Go and `.conversation_id()` in Rust. It has no value by default. When you supply one, the SDK writes it to `gen_ai.conversation.id`, and calls that carry the same ID are linked into one conversation.

Choose the value with care. The ID is exported in both content modes: `metadata_only`, which leaves prompts and responses out of spans, and `content`, which includes them. Personal data and secrets must stay out of it, so use an opaque label such as `conv_42`.